**If nearly everything in the Pitch Agent's slide guidance bends to the template, what stays fixed?**

Five principles remain constant regardless of template, according to the formatting standards of the pitch-deck skill in Anthropic's Pitch Agent plugin (anthropics/financial-services repository). Text must be readable against its background. Tables must be actual table objects, which rules out text lined up with tab spacing. Content should fill the available space appropriately. Formatting should be consistent across parallel elements. Charts and images should be properly sized. Colors, fonts, spacing and layout follow the template, while these five apply to every deck.